One engineer, working for weeks instead of months, built a Claude agent whose job is to write a patch and open the pull request (PR) for it. Anthropic gives this as an example of a customer shipping in production on Claude Managed Agents. The patch-writing agent is paired with Seer, a debugging agent, and the company behind the pairing is Sentry.